**I'd rather Claude Code didn't swap models on its own when a safety check objects to my prompt. Can it ask me first?**

Yes. Run `/config`, select **Switch models when a message is flagged**, and choose **Ask each time**. The equivalent in your settings file is the `switchModelsOnFlag` key:

```json
{
  "switchModelsOnFlag": false
}
```

After that, when a safety classifier flags a request that would move to a fallback model, Claude Code pauses and offers two options: switch to the fallback model, or edit your prompt and retry. The prompt doesn't appear everywhere. A flagged category with no fallback model ends in a refusal, as do non-interactive mode and SDK integrations that can't show the prompt. Subagents that Claude starts with the Agent tool don't pause to ask either.